In the settings file of a dental-supply ordering bot, a single field named "AWS model" holds one value. A second service at the same distributor calls the InvokeModel API, and its developer wonders whether that value for Claude Haiku 4.5 can simply be reused.

Claude Haiku 4.5 has two Amazon Bedrock model IDs, and the right one depends on the access path:

- Amazon Bedrock: `anthropic.claude-haiku-4-5`
- Amazon Bedrock (bedrock-runtime): `global.anthropic.claude-haiku-4-5-20251001-v1:0`

The `bedrock-runtime` endpoint is the one that offers the InvokeModel and Converse APIs, with Bedrock-style model IDs. The second service therefore needs the long ID, which starts with `global.` and ends in `-v1:0`. The distributor's settings file should carry two fields, one per path. Neither value matches the Claude API ID, `claude-haiku-4-5-20251001`.